A missing minutes format is a reason to hold off drafting, not a reason to fall back on a generic layout. When the practice-level CLAUDE.md for Anthropic's corporate-legal plugin says nothing about how minutes are formatted, the required next move is the cold-start interview, `/corporate-legal:cold-start-interview`, which asks targeted questions per active practice area and writes the practice profile. The instruction to run it first comes from the plugin's board-minutes skill.